To see who is working a matter, a reader of the matter log in Anthropic's litigation-legal plugin checks two places. The law firm, its lead partner, that partner's email and the engagement letter status are stored as `firm`, `lead`, `email` and `engagement` under `outside_counsel`. The company's own business lead, HR partner and communications contact are stored as `business_lead`, `hr_partner` and `comms_contact` under `internal_owners`, where the sample row leaves unused roles empty:

```yaml
    hr_partner: null
    comms_contact: null
```

Both blocks are part of the `_log.yaml` row produced by the `/matter-intake` skill in the claude-for-legal repository.